The customer-inquiry-intake skill in Claude for Manufacturing handles a request for quotation (RFQ) exported from a customer portal by having Claude extract it into the intake form, even though the field names are the portal's and come in an unfamiliar order. It also tells Claude to note the export's generation timestamp. An export pulled a week ago may no longer match what the portal says today, and the response deadline is usually counted from the portal's date rather than the day the file reached the plant.